**`human_review`: a field only the API route needs**

`human_review`, under `inference_data_privacy`, is how a Claude Admin API request turns Anthropic Human Review off while assigning a Google Cloud Storage bucket for Enterprise Frontier Safeguards (EFS, beta). An attach alone leaves the review on, so the request includes:

```python
"human_review": {"type": "disabled"},
```

Setting this in the same request resolves the error `human_review_on_with_external_storage`. The error `approval_required` is different: Anthropic must approve turning the review off first. In the Claude Console, saving the workspace with the bucket selected turns the review off, which can take up to 2 hours.